**Our LLM grader loves the new variant. Isn't a higher score simply better?**

*We grade our Claude app's outputs with another model. After I added section headers to the response format, the score leapt. I assume the judge is objective, so that's a win?*

Hold off on celebrating. With a model-as-judge grader, a gain bigger than the edit could reasonably produce is grounds for suspicion first. The judge may be rewarding a surface pattern your change introduced, such as those headers, and not better answers. From the score alone, a gamed judge and a true breakthrough look identical. Read a handful of outputs yourself, show them to whoever owns the eval, and confirm the improvement is real before building on it.